**Q: Our multi-agent harness has served us well. What changed in the models that would justify simplifying it?**

Anthropic's article "Building agents: When to fold subagents into your main agent loop" (October 22, 2026) dates the shift to Opus 4.5, when models became capable of managing far more in a single loop than most teams expected. It adds that thinking cannot be turned off on Opus 5.5 and Fable 5.1, and that recent models increasingly narrate their progress and check their work as they go, which makes some harness elements redundant. Upgrades are another reason. Anthropic says a simpler loop is easier to move to the next model, and that in migrations it helped customers with, rigid multi-agent structures were often what stopped the new model from doing more of the work.